`roots`, `advertisedExtensions` and `elicitCapability` are MCP Inspector catalog fields that shape what a server is told about the client. `roots` lists `{ "uri", "name" }` items advertised through the `roots` capability. `advertisedExtensions` holds per-extension overrides of which extensions the Inspector advertises, keyed by extension id. `elicitCapability` is `off`, `url`, `form` or `both` (the default), and only `mcpdo`, the package's experimental connection client, reads it.

```json
{
  "type": "http",
  "url": "https://api.example.com/mcp",
  "roots": [{ "uri": "file:///Users/me/project", "name": "project" }],
  "elicitCapability": "form"
}
```